After retiring an internal reporting service, an IT administrator finds that her organization still has a delivery destination registered for it. She wants to remove that registration as part of the cleanup.

The registration is an organization webhook endpoint, and the Claude API's beta organization Webhooks API deletes one with the DELETE method on that endpoint's path:

```
DELETE /v1/organizations/webhooks/{webhook_endpoint_id}
```

She substitutes the endpoint's ID for `{webhook_endpoint_id}`. The same path serves three operations, distinguished by method: GET retrieves the endpoint, POST updates it, and DELETE deletes it. To confirm that she has the right target before deleting, she can first send `GET /v1/organizations/webhooks/{webhook_endpoint_id}` to retrieve it, or `GET /v1/organizations/webhooks` to list all of the organization's webhook endpoints.